Staff at a logistics group's new Dutch branch report that they can't sign in to Claude with their usual company login, although head office colleagues can. Tomas, the help desk manager, knows the branch's email domain was verified last week.

The place to look is the Domains page of the parent organization console at admin.claude.com, part of centralized management (in beta on Enterprise plans). It holds the verified email domains of the parent organization, meaning the company, and every child organization under it shares them. Each domain signs in through the identity provider chosen for it, or through several with split domains. A domain with no identity provider has no single sign-on (SSO), so a parent owner or admin should check that the branch's domain has one. A verified domain can belong to only one parent organization.